A Claude Code revocation can target a subject instead of one credential, and the Claude Compliance API identifies that subject by a prefixed ID in the `claude_code_credential_revoked` activity. An ID starting "cagt_" names an agent identity whose created sessions were all targeted, and it appears in `agent_id`. When all credentials delegated from a session were revoked, a "cse_" ID appears in `session_id`. The same holds for a runner pool, with a "ccpool_" ID in `runner_pool_id`, and for a runner, with a "ccrunner_" ID in `runner_id`. All four fields are optional.